**How to download and verify the offline Claude Desktop `.deb`**

The offline package of Claude Desktop on third-party (3P) installs the app on Ubuntu devices that can't reach `downloads.claude.ai`. Fetch it on an internet-connected computer that has `curl`, `dpkg-deb`, and `gpg` 2.4.1 or later. An Ubuntu 24.04 computer qualifies.

**1. Download the package and its signature.** Start in an empty folder. Change `x64` to `arm64` for Arm devices, and use a separate folder for each architecture if you deploy to both.

```bash
arch=x64
url=$(curl -fsS -o /dev/null -w '%{redirect_url}' "https://api.anthropic.com/api/desktop/linux/$arch/offline/latest/redirect")
curl -fo claude-desktop-offline.deb "$url"
curl -fo claude-desktop-offline.deb.asc "$url.asc"
```

**2. Verify the signature.** You have to do this yourself, because `apt` doesn't check the signature of a file that you download. Import Anthropic's signing key on the same computer, then verify:

```bash
curl -fsSLO https://downloads.claude.ai/claude-desktop/key.asc
gpg --import key.asc
gpg --assert-signer 31DDDE24DDFAB679F42D7BD2BAA929FF1A7ECACE \
  --verify claude-desktop-offline.deb.asc claude-desktop-offline.deb
```

**3. Read the output.** Continue only when both of these lines appear:

```text
gpg: Good signature from "Anthropic Claude Code Release Signing <security@anthropic.com>" [unknown]
gpg: asserted signer '31DDDE24DDFAB679F42D7BD2BAA929FF1A7ECACE'
```

A warning that the key isn't certified with a trusted signature also appears, and you can ignore it. A message that the key is revoked or expired means that you stop.

**4. Confirm which package you have.** A valid signature doesn't identify the file, so read its fields:

```bash
dpkg-deb -f claude-desktop-offline.deb Version Architecture
```

The version must be the one you expect, and it must end in `+offline`. The architecture must read `amd64` for x64 devices or `arm64` for Arm devices.